**Where an administrator can set Claude Desktop on 3P configuration**

An administrator who configures Claude Desktop on 3P, the third-party deployment of the app, has three default places to supply a managed-configuration key: an MDM (mobile device management) profile, the local configuration file, or the response of a bootstrap server. A label on an individual key's entry can override that default, so the three routes are not guaranteed for every key. To learn whether a key works in an Admin Console deployment as well, look for the badge named "Admin Console" on that key.